Interleaved thinking support in the Messages API, meaning reasoning between tool calls, covers ten models on Microsoft Foundry (hosted on Anthropic) and Claude Models on Google Cloud (Google managed) that Microsoft Foundry (hosted on Azure) does not list. They are Claude Fable 5.2, Claude Fable 5.1, Claude Fable 5, Claude Mythos 5.2, Claude Mythos 5.1, Claude Mythos 5, Claude Opus 5.6, Claude Opus 4.7, Claude Opus 4.6 and Claude Sonnet 4.6. All ten have Available status on the first two platforms.